Why does one add-on go in while another is turned away? A developer at a solar-panel installer is asking this after a script tried to give Claude two new add-ons for the field crews' Slack channel and only one was accepted. She has started guessing at a pattern by trial and error.

Guessing isn't needed. In the Claude Tag API, a beta limited to Claude Enterprise organizations, a Claude Tag Bundle supplies Claude's tools in Slack and loads plugins into its sessions. The Claude Tag Bundle rules and limits define three things: which plugins can be added, the rules for entries in the plugin list, and the limits that apply. The API refuses a plugin that doesn't meet the conditions for adding it, so she should compare the rejected plugin against them. Checking also matters before a removal, because the API can't add back some plugins, such as one limited to a group of members.